**An endpoint URL versus a token and a connection**

When setup effort is the question, the two ways of receiving Zoom events ask for different things. One needs just an endpoint URL, and the Zoom plugin for Claude identifies that simpler route as webhooks. The other involves both an access token and a connection, which makes it more complex. In the comparison table of the plugin's `setup-zoom-websockets` skill, that more demanding route is Zoom WebSockets.